Every decision that a status report asks leadership to make should arrive with two things: the context behind it and a recommendation. The aim is to make the decision easy for the people who have to take it. This advice is the third and last tip in the status-report skill of Anthropic's Operations plugin.